Get Federation Rule and Update Federation Rule are two Claude API endpoints that act on a single federation rule through one shared path, where `{federation_rule_id}` identifies the rule.

```
GET /v1/organizations/federation_rules/{federation_rule_id}
POST /v1/organizations/federation_rules/{federation_rule_id}
```

**GET** retrieves the rule and **POST** updates it. Both require an OAuth access token with the `org:admin` scope, and Admin API keys are not accepted.